Measured in tokens, `web_tools.max_content_tokens` limits how much of each fetched page the model reads. It is a server-wide setting of self-hosted Claude Managed Agents, so it covers every agent on the server once the operator adds it and applies the change. Adding it also turns on the web tools `web_search` and `web_fetch`, whose queries and URLs can carry session text to the search service and to the sites read.